A developer on a museum audio-guide backend wrote a custom transport to time each outgoing call to Claude, and it worked on his laptop. For the office deployment he added a proxy address to the same HTTP client, and the timing output went silent even though replies kept arriving.

This matches how the Anthropic Python SDK's `DefaultHttpxClient` treats the two options. `DefaultHttpxClient` is the class passed as `http_client` to customize how the SDK sends requests, and it accepts both `proxy` and `transport`. When it receives the two together, requests travel through the proxy and the transport is not used. His timing code lived in the transport, so it stopped seeing traffic once `proxy` was set. For requests to use the transport again, he has to leave `proxy` out of that `DefaultHttpxClient`.